**Anatomy of a document block for Claude API citations**

A `document` content block in the Claude Messages API carries several keys, and each has a separate job when Claude answers with citations, meaning references to the passages behind its claims. This Python SDK request sends a long handbook:

```python
import json
import anthropic

client = anthropic.Anthropic()
response = client.messages.create(
    model="claude-opus-5-6",
    max_tokens=1024,
    messages=[{"role": "user", "content": [
        {
            "type": "document",
            "source": {"type": "text", "media_type": "text/plain", "data": handbook},
            "title": "Trail Crew Handbook",
            "context": json.dumps({"edition": 4, "region": "north"}),
            "citations": {"enabled": True},
            "cache_control": {"type": "ephemeral"},
        },
        {"type": "text", "text": "When do crews inspect bridges?"},
    ]}],
)
```

The `source` key holds the evidence. Its text is the only part of the block that a citation can quote.

The `title` and `context` keys are optional descriptions. Both are passed to the model and neither is citable. Since `title` has a length limit, metadata such as the edition and region belongs in `context`, which takes ordinary text or, as here, stringified JSON.

The `citations` key switches the feature on. Doing so adds slightly to the input token count, because of additions to the system prompt and the chunking of the document, which for plain text means splitting it into sentences.

The `cache_control` key applies prompt caching to the handbook and belongs on the top-level document block. If the handbook reaches the minimum cacheable length, a later question sent with the same document benefits from the cached content, and the answer can still include citations. The citation blocks that appear in responses are different: they can't be cached directly.